Pictures can reach a Claude model in three ways through the beta Messages API (`POST /v1/messages`): encoded as base64, referenced by web address, or referenced by file ID. An address is given as `url` in an object of `type: "url"`, while a file ID is given as `file_id` in an object of `type: "file"`. Whichever object is chosen becomes the `source` of a content block whose type is `"image"`. In this example, `FILE_ID` is a placeholder:

```json
{"type": "image", "source": {"type": "file", "file_id": "FILE_ID"}}
```